A freelance developer expected to be asked which models he felt like testing, and planned to pick just his favorite. The question he meets under Anthropic's eval-audit-and-sweep skill, from anthropics/cwc-workshops, is framed differently. For the model-access check before a sweep, Claude is told to pre-select all three model families by default and to phrase the prompt as "deselect any model you don't have API access to" rather than "which do you want". Access, not preference, is what the question asks about. The skill defines the sweep grid as the full cross-product of every model the user can call and all applicable parameter dimensions, and it tells Claude not to invite the user to trim that grid. The developer is prompted to remove only the models he cannot call.